Sorting a planned configuration by what each object is helps when using Anthropic's beta Terraform provider. Something an agent works with, such as an environment, vault or memory store, falls under the Managed Agents kind. An agent or memory that lives on Amazon Bedrock belongs to a separate kind, Managed Agents on Amazon Bedrock. Workspaces, service accounts, federation settings and external keys make up the Organization kind. If an object isn't among the types you know, or you need a data source, look it up on the Terraform Registry under `anthropics/anthropic`.